Claude Opus 5.6, Fable 5.2, Opus 4.6 and Sonnet 4.6 have the same platform footprint for keep-tail compaction, the Messages API beta that summarizes older turns and keeps recent turns word for word. Each is listed on the Claude API, Amazon Bedrock (bedrock-runtime), Claude Platform on AWS, Claude Models on Google Cloud (Google managed) and Microsoft Foundry (hosted on Anthropic). None of the four is listed on plain Amazon Bedrock or on Microsoft Foundry (hosted on Azure).